Grace leads a mobile team and is reviewing a teammate's new Claude Code plugin. The teammate labeled it with capital letters, a space and an exclamation mark, and Grace needs to tell him which characters are allowed.

The rules apply to the `name` field in `plugin.json`, the manifest file that configures the plugin. The plugin-dev manifest reference sets these requirements. The name must be unique across all installed plugins. It may contain only lowercase letters, numbers and hyphens, with no spaces or special characters. It must start with a letter, and it must end with a letter or a number.

Uniqueness matters because the name is the plugin's identifier and is used for conflict detection with other plugins. Grace asks for a lowercase, hyphenated value that no installed plugin already uses, such as:

```json
{
  "name": "code-review"
}
```